An estimated duration of more than 10 minutes is enough for the Anthropic Go SDK to refuse a non-streaming Messages request. The estimate concerns how long the request could run, and it is made before anything is transmitted, so the Claude API never receives the refused request. The caller sees this error text instead of a message:

```
streaming is required for operations that may take longer than 10 minutes
```

The input to that calculation is the request's `MaxTokens` value. Switching to `client.Messages.NewStreaming()` (recommended) or passing a non-zero `option.WithRequestTimeout()` avoids the refusal.